Live editing of Google files in Claude starts with the Google Docs, Google Sheets, and Google Slides connectors turned on. If the needed connector is off when Claude is asked to edit a Google file, Claude prompts the user to connect it and then continues with the request. Next, paste a Docs, Sheets, or Slides link into the chat, or ask Claude to create one by name, such as "make a Google Slides deck from these notes." A request for a generic "doc" or "deck" that does not name Google creates a local file instead.